Before linking a furniture maker's private parts-catalog server to claude.ai, a developer starts drafting a script to generate a certificate, plus a reminder to regenerate it by hand. He is unsure how Anthropic would come to trust something he issued himself.

The Claude Enterprise MCP tunnel stack, which connects private Model Context Protocol (MCP) servers to claude.ai, includes a component for this job. Named `setup`, it creates the server certificate for the stack's proxy along with the certificate authority (CA) that signs that certificate. It then uses a setup token to add the CA to the tunnel, and that step is what allows Anthropic to verify the proxy's certificate.

Renewal happens through scheduled runs of `setup`. The component relies on the tunnel certificate API, which is in beta, unless the team uses its own certificates.